**Case study: from poor screenshots to a finished slide deck with Claude Fable 5**

An operations lead uploads a set of screenshots from an internal web application. Some are blurry and one is flipped. The request mixes several threads: summarize the trends, build a spreadsheet, draft slides, and work out what should happen next.

**Reading the images.** Claude Fable 5 is substantially more accurate than Claude Opus 4.8 on detailed screenshots, web applications, and dense technical images, and it often uses fewer output tokens on them. For flipped, blurry, or noisy inputs it is trained to use bash and crop tools, so the developer includes both in the setup.

**Deciding what to do.** Complex, multithreaded requests that leave the next steps to the model suit Claude Fable 5, which navigates ambiguity better than Claude Opus 4.8. Had the lead supplied a precise specification, a different gain would apply: better first-shot correctness on complex, well-specified problems. Early testers reported single-pass implementations of systems that once took days of iteration.

**Avoiding overplanning.** Because the task is ambiguous, the developer adds this instruction so that Claude Fable 5 does not overplan. Its final sentence leaves the model's thinking blocks unrestricted.

```text
When you have enough information to act, act. Do not re-derive facts already established in the conversation, re-litigate a decision the user has already made, or narrate options you will not pursue in user-facing messages. If you are weighing a choice, give a recommendation, not an exhaustive survey. This does not apply to thinking blocks.
```

**Producing the deliverables.** Spreadsheets and slides fall under enterprise workflows, along with documents and financial analysis. Here too Claude Fable 5 improves on Claude Opus 4.8: it follows instructions, stays in scope, and produces professional-grade output.